Letting one specific workflow, and nothing else, obtain Claude API access through Workload Identity Federation takes a rule that describes the workload precisely. Useful details are which repository ran it, who owns that repository, the branch or environment, and the triggering event. Choose IDs where you can, because someone else may take over a name that was freed by renaming or deleting. With Anthropic's Terraform provider, these conditions are the rule's `claims`, set on `anthropic_federation_rule`:

```hcl
match = {
  claims = {
    repository_id       = var.github_repository_id
    repository_owner_id = var.github_repository_owner_id
    event_name          = "push"
    ref                 = "refs/heads/main"
  }
}
```